**`budget_tokens`**

`budget_tokens` is the thinking budget in a Claude API extended thinking request. It sets the maximum number of tokens Claude can use for reasoning before the final answer. Two rules apply: the minimum value is 1024, and the request's `max_tokens` must be greater than `budget_tokens`. The field sits inside the `thinking` object, as in this Python code, where `params` holds the request parameters:

```python
params["max_tokens"] = 2024
params["thinking"] = {
    "type": "enabled",
    "budget_tokens": 1024
}
```